Two developers on a museum's audio-guide project disagree over an architecture diagram. One has drawn Claude's data flowing into the museum's own bucket. The other points out that the workspace never had a bucket connected and that Anthropic holds encrypted copies of its prompts and responses.

The second developer is describing Anthropic-managed storage, and a workspace on it isn't on Enterprise Frontier Safeguards (EFS), precisely because Anthropic stores those encrypted copies. A workspace with Enterprise Data Controls stays on Anthropic-managed storage. EFS, a beta offering for eligible organizations, writes Sealed Safety Data to storage that the customer owns, which is why EFS is Zero Data Retention (ZDR). The main difference between the two is where Sealed Safety Data is stored, so the diagram should show Anthropic-managed storage until the workspace is set up for EFS.